Slow-tool levers on the Claude API reduce the time between model calls. Independent read-only tool calls can run concurrently and can start as each one finishes streaming; repeated calls can be cached; timeouts can be added. For a custom tool that takes minutes, async tools are the option, and their output must be handled safely. Skip these changes or watch them closely for tools that are near-instant, and for tools that have side effects or must run in a set order.